**How to connect a Google Cloud Storage bucket in the Claude Console**

These steps start customer-owned storage for Enterprise Frontier Safeguards (EFS, beta), which places a workspace's Sealed Safety Data in a bucket that you own. An Organization Admin performs them after your Google Cloud organization policies have been checked.

1. Open the Data retention page in the Claude Console, select **Organization** at the top, and click **Connect storage**. Confirm that you're in the Anthropic organization whose workspaces will use the bucket.
2. Look at how the dialog opens. On Claude Platform, select **Google Cloud Storage**. On Claude Models on Google Cloud (Anthropic managed), there is no provider question, and the dialog already holds the number of the project whose organization will use the bucket. Different behavior there means you're in the wrong organization, so open the Claude Console from that project.
3. Enter your project's number, or check the prefilled one. Type a new bucket name that's unlikely to be taken. Under **Google Cloud region**, keep `us-east5` or pick another supported region.
4. Review those three values before you click **Continue**. Afterward, the only way to change them is to delete the storage destination, which is Anthropic's record of your bucket, and connect it again.
5. Select **Terraform**, enter your project's ID, and download `customer-bucket-setup-gcs.tf` into an empty folder.
6. Run the setup commands from that folder. The dialog displays the two `terraform` commands with your own values in place.

Contact your Anthropic account team if **Connect storage** is missing or unavailable, or if **Google Cloud Storage** is marked **Not available yet**.